In one Claude Code session, Claude might edit a Go file and later a Python file, with both language server binaries installed and neither code intelligence plugin present. You would see at most one offer to install a plugin, and it would concern Go, because that was the first matching file edited. The Python edit brings no second offer in that session. This once-per-session limit applies to the dialog titled **LSP plugin recommendation**.